**We're planning a move from Amazon Bedrock (bedrock-runtime) to Claude Platform on AWS. Our coding tool shows file contents live while Claude writes them into a tool argument. Do we lose that after migrating?**

No. What you describe is fine-grained tool streaming, which passes a tool's input to your client as it is generated, without server-side buffering or JSON validation. It works with the Messages API for all models on each AWS route: Amazon Bedrock, Amazon Bedrock (bedrock-runtime), and Claude Platform on AWS.

Keep `eager_input_streaming` set to `true` on the tools that need it and keep streaming enabled on the request. Carry your parse guard over as well, because the fragments can add up to invalid JSON and a `max_tokens` stop can truncate a parameter.